**What kinds of questions can I put to Revax? Just income tax, or more?**

Far more than income tax. According to its listing in the Claude marketplace, Revax, an AI tax research assistant for accountants and professional tax advisers, takes any tax, accounting-compliance or HMRC-related question. The listing names VAT, income tax, corporation tax, CGT, IHT, payroll and NIC, stamp duty, R&D relief, self-assessment and tax procedure. So a question about a VAT treatment, a stamp duty point or a procedural matter involving HMRC all fall within the scope that Revax describes for itself.